Two kinds of mistake have their own error codes when Claude Code is connected to Asana's V2 MCP server. If the redirect URL or port does not match, the error to expect is `invalid_redirect_uri`. If the client ID or client secret is wrong, it is `invalid_client`. Claude is told to offer troubleshooting for both after printing the steps, an instruction that closes the `/asana-setup` command in the Asana plugin of anthropics/claude-plugins-official.